The dropdown select pattern in the team-chat skill of the Zoom plugin, a partner-built Claude plugin in the anthropics/knowledge-work-plugins repository, describes how to collect a choice through Zoom's Chatbot API in three steps. First, the integration sends a card that contains a select/dropdown element. Second, the user selects an option and submits it, or triggers an action. Third, the integration handles the selection via webhook and updates its state.